Five tools share the `html_` prefix in the tool list of a Claude marketplace plugin that brings Botify's GEO and SEO data into Claude. Three of them are `html_fetch`, `html_grep` and `html_structured_data`, and the other two are `html_code_executor` and `html_pageworkers_preview`. The plugin that supplies this HTML group is Botify MCP.